# Shaping output with a schema, and tracking a token budget

To have Claude's response follow a JSON schema, a Claude API request uses structured outputs. The developer places the schema under `schema`, sets `type` to `"json_schema"`, and passes that object as the `format` field of `output_config`. A different need, tracking a token budget across contexts, is handled by the `task_budget` field of the same object. The beta `POST /v1/messages/count_tokens` endpoint takes `output_config` with either field, and neither is required.

```json
{
  "output_config": {
    "format": {
      "type": "json_schema",
      "schema": {"type": "object", "properties": {"answer": {"type": "string"}}}
    }
  }
}
```